# Questions and answers: two explicit S2 rules in the run1-toml migration

**What was compared?**
The first dogfood run of Anthropic's code-migration-kit-with-claude-code migrated toml 0.10.2 from Python to TypeScript, and its difference report is preserved under `examples/run1-toml` as a run artifact. It sets Translation A of `toml/encoder.py`, produced by following the rulebook, against Translation B, a scratch baseline. Rulebook section S2 had explicit rows for datetimes and for very large integers, and the report ruled "rulebook right" on both.

**What did S2 say about datetimes?**
The row reads "do NOT use JS Date". A used tz.ts class stubs holding components plus a raw offset. B used `Date` with `toISOString()`, which always yields UTC with milliseconds:

```
Python (A can reproduce):  2020-01-02T03:04:05+02:00
B:                         2020-01-02T01:04:05.000Z
```

**What else did `Date` lose?**
Beyond rebasing non-UTC offsets, B could not express naive datetimes, had no representation for date-only or time-only types, and dropped the `_dump_time` local-time rule. The report called the verdict decisive and said the rule predicted exactly these failure modes.

**What did S2 say about large integers?**
Integers beyond MAX_SAFE_INTEGER receive a TODO marker and are translated as number. For `2**53`, the results were:

```
Python and A (Number.isInteger):  9007199254740992
B (Number.isSafeInteger):         9007199254740992.0
```

**Why did B's safety check lose?**
It changed the emitted type, silently converting a TOML integer into a TOML float, while A's output matched Python. The report treated B's extra `bigint` support separately, as out-of-scope but harmless scope creep.